Progress on a background workflow run in Claude Code can be checked without typing `/workflows`. Two keys do it: the down arrow moves focus to a one-line progress summary, and Enter expands that line. The summary is shown as long as the run is going, and it sits in the task panel, located below the input box. This applies wherever dynamic workflows are supported, namely paid plans (Pro after enabling in `/config`), the Anthropic API, Amazon Bedrock, Google Cloud's Agent Platform and Microsoft Foundry.